**Q: I'm in procurement and curious how claude-for-legal handles the plumbing of an AI deal: who else is involved, where the data goes, and what happens when we leave. Does the vendor review cover that?**

It does, through three terms in the vendor-ai-review skill of the ai-governance-legal plugin, in Anthropic's claude-for-legal repository.

The subprocessors / model providers term asks whether the vendor uses sub-vendors for the model, whether those sub-vendors are disclosed, and whose terms govern.

Data residency asks where your data is processed and, as a separate question, where it goes for inference.

Term and termination asks what happens to your data when you terminate the agreement, and what the deletion timelines are.